**`tools/list` under MCP sessions**

`tools/list` is the Model Context Protocol (MCP) endpoint that returns a server's tools. As SEP-2567 (created 2026-03-11) explains, its result could be session-dependent under the spec of that time, so a client could not assume that a list fetched in one session was valid in the next. Every list endpoint had to be treated as potentially session-scoped and re-fetched per session. This held even when the tool set was fixed at build time and never changed, which is the common case.